Pairing Claude Sonnet 5.6 with its predecessor as an advisor doesn't work: the Claude API responds with status 400 when Claude Sonnet 5.5 fills that role. Configurations that still point to the older model need a supported replacement, which can be another use of Claude Sonnet 5.6. The restriction applies to the advisor tool, a feature that's still in beta.